A dashboard built by Mei, an internal tools developer, marks dozens of repositories as having Claude Approvals switched off. Their owners insist that nobody touched the setting. Her code treats a missing value as false.

That reading is wrong for the Compliance API activity feed (`GET /v1/compliance/activities`). In a `claude_code_review_repository_updated` activity, recorded when a Claude Code Review repository configuration is updated, `approvals_enabled` is absent in two different cases. In the first, no value is saved, which isn't an off: the repository then follows its GitHub organization's value. In the second, Claude Approvals was off both before and after the change.

`previous_approvals_enabled`, the value before the change, follows the same pattern. It is absent when no value was saved, or when the setting was off before and after the change. Mei's dashboard should show an absent field as undetermined, because absence alone cannot separate an inherited value from an unchanged off.